The user profile and eligibility list calls, together called onboarding calls, bring a customer onto Enterprise Frontier Safeguards (EFS) on Claude Platform. They don't require a credential tied to a particular workspace: one for any workspace in the organization carrying your customers' traffic works. On your own machine, authenticate these calls with CLI sign-in. For a workload, use a Workload Identity Federation token that has the `workspace:developer` scope.